To hand Claude a group of message requests as one batch from C#, collect them in a list and submit the list in a single awaited call. With the Anthropic C# SDK and its Message Batches API, that list is the `Requests` property of `BatchCreateParams`, and the call that accepts it is `client.Messages.Batches.Create`. This example submits one request to `claude-opus-5-6`:

```csharp
AnthropicClient client = new();

var batch = await client.Messages.Batches.Create(new BatchCreateParams
{
    Requests =
    [
        new()
        {
            CustomID = "req-1",
            Params = new()
            {
                Model = "claude-opus-5-6",
                MaxTokens = 1024,
                Messages = [new UserMessageParam { Content = "Hello" }],
            },
        },
    ],
});
```